**Serving a self-hosted sandbox while a workflow runs**

If you host the sandbox for a Claude Managed Agents (beta) session yourself, the threads of a dynamic workflow run will send sandbox tool calls to your client. You find them on the session-level event stream, known as the primary thread's stream, next to the run's custom tool calls and tool confirmations. To see which of the run's threads issued a call, read the event's `session_thread_id`. To reply, send only the call's identifier: `tool_use_id` or `custom_tool_use_id`.